`item.Result`, on a result item from the Claude Message Batches API in the Anthropic C# SDK, has four methods for picking the outcome of a request: `TryPickSucceeded`, `TryPickErrored`, `TryPickCanceled` and `TryPickExpired`. The items come from `client.Messages.Batches.ResultsStreaming(batch.ID)`. Below, the first two methods are used as conditions, each filling an `out` variable with the matching outcome.

```csharp
if (item.Result.TryPickSucceeded(out var ok))
{
    // read ok.Message.Content
}
else if (item.Result.TryPickErrored(out var failed))
{
    // read failed.Error.Error.Type.Raw()
}
```